**Q: Once the campaign budget is approved, can I leave it alone until the end? I've totaled the ad spend and that's my number.**

The campaign-plan skill in Anthropic's marketing plugin advises against both parts of that. Its budget optimization principles say to shift budget monthly based on performance data, with the warning "do not set and forget". They also say to account for production costs, not just media spend, so a total made only of ad spend is incomplete. A third principle adds a buffer: include a 10-15% contingency for unexpected opportunities or overruns. Applied to your plan, that means adding the cost of producing the content, adding the contingency, and reviewing the allocation each month.